From 20% in 2023 to 87% in the 2026 report: that is how far generative AI use by chief legal officers (CLOs) rose, according to figures that Anthropic quotes in the foreword of its guide "Claude for the legal industry." Anthropic attributes the numbers to the 2026 General Counsel Report from FTI Consulting and Relativity.